**`stop_sequences=["</relevant_indices>"]` and parsing the reply**

`stop_sequences=["</relevant_indices>"]` is set on the reranking call to `claude-haiku-5-5` in the Claude Cookbook's "Retrieval augmented generation" guide (July 2, 2024). The stop sequence trims the closing tag, so the reply looks like `<relevant_indices>1, 4, 7`. The Python code keeps what follows the opening tag, splits it on commas and converts each item to `int`. `get_text` is the guide's helper for reading the response text.

```python
response_text = get_text(response).strip()
indices_str = response_text.split("<relevant_indices>")[-1].strip()
relevant_indices = []
for idx in indices_str.split(","):
    try:
        relevant_indices.append(int(idx.strip()))
    except ValueError:
        continue
```